Lukas, a data engineer at a retail chain, is designing a warehouse table to hold snapshots of his organization's Claude spending caps, and he needs to know which columns to plan for.

The Claude API's beta Get Spend Limit endpoint, `GET /v1/organizations/spend_limits/{spend_limit_id}`, answers a successful call with HTTP 200 and a `BetaSpendLimit` object, which is a configured cap on metered spend for one scope and period. Its example response has ten top-level fields: `id`, `amount`, `auto_raise`, `created_at`, `currency`, `is_enabled`, `period`, `scope`, `type` and `updated_at`. There, `type` is set to `"spend_limit"`. Two of the fields, `auto_raise` and `scope`, are nested objects in that example, so Lukas has to flatten them or store them as JSON.